**Which params type describes a batched request in Rust?**

When describing the model, prompt and token limit for an entry in a Claude message batch, a Rust developer may reach for `MessageCreateParams`. That is the wrong type for the Message Batches API in the Claude API Rust SDK. Every request in the batch is described with its own builder-made value, and the type to use is `BatchCreateRequestParams`.

```rust
let hamlet_params = BatchCreateRequestParams::builder()
    .model("claude-opus-5-6")
    .messages([MessageParam::user("Summarize Hamlet")])
    .max_tokens(16000)
    .build();
```